**Getting Zoom Quality of Service data without polling**

Telemetry that arrives 4-6 times per minute over webhooks/WebSocket spares an app from polling Zoom's Reports API for Quality of Service data. The partner-built Zoom plugin in anthropics/knowledge-work-plugins gives that frequency in its rate-limiting guide and says the push-based approach drastically cuts the number of API calls. The mechanism it recommends, as the fifth of its best practices, is QSS.